**The installer says another installation is running, but nothing is**

*Trying to put Claude Desktop on my Windows machine. It keeps complaining that another installation is in progress. I've looked, and there isn't one.*

This is the concurrent installation error, a Windows-specific issue with the Claude Desktop installer. When it reports an installation in progress and you've confirmed none is running, try launching the installer as Administrator. If you then find PATH unchanged after the install completes, open a new terminal window, since PATH updates reach only new terminal sessions.